A veterinary-clinic scheduling company wants a nightly job that confirms its automation is pointed at the right Anthropic account before it touches anything. The developer, Tomasz, has been hand-writing HTTP requests and pasting a secret into the headers.

The Python SDK already covers this through the Admin API, which manages an organization's members, workspaces, invites and API keys programmatically. Tomasz puts a Console Admin API key (it starts with `sk-ant-admin...`, and only organization members with the admin role can provision one) into `ANTHROPIC_API_KEY`. The default `anthropic.Anthropic()` client reads it from there with no arguments. Admin API endpoints sit under `client.organization`:

```python
client = anthropic.Anthropic()

organization = client.organization.retrieve()

print(f"id: {organization.id}")
print(f"name: {organization.name}")
```

The call returns the organization that the credential belongs to, so the job can compare its `id` or `name` with the expected value.